A developer is writing a small gateway that forwards requests from a real-estate listing tool to Claude Platform on AWS, the Anthropic-operated service reached through an AWS account. The gateway handles several kinds of traffic: generating descriptions, listing models, uploading floor-plan files, and a few administrative calls. He needs to know which of them must say where in the organization they belong.

That job falls to the `anthropic-workspace-id` header, which names the workspace a request targets. It is required on inference and resource requests, such as calls to the Messages API, Models API, Files API and Claude Managed Agents endpoints. So the description, model-listing and upload routes all need it. Admin API requests do not require the header, and the gateway can forward those without one. The platform's SDK client, `AnthropicAWS` in Python (in beta), handles the header for code that uses it.